**New here. When the agent launches a workflow, what can I show the user right away?**

Use `workflow_run.created`, which Claude Managed Agents (beta) sends when the agent starts a workflow run. It carries `workflow_run_id`, `name`, `description` and `phases`, the named stages the workflow declares:

```json
"phases": [
  { "id": "wrph_01Kd3b7c9", "name": "Reconcile the findings", "description": null }
]
```

The `phases` list is always present but can be empty. Each entry has an `id`, a `name` and a `description`. Any `description`, for the run or a phase, is `null` when the workflow gives none, so render it conditionally. Names and descriptions are text the model wrote and can echo words from your request. The run's `name` can also be one that the server assigned.